**The `url` field for hosted images in Claude requests**

`url` holds the web address of an image that Claude should look at. It sits in the `source` object of an image block, next to `"type": "url"`, and those two keys are the whole object: there is no `media_type` and no base64 step. A text block in the same user message carries the instruction. With the Claude API Python SDK:

```python
import anthropic

client = anthropic.Anthropic()

response = client.messages.create(
    model="claude-opus-5-6",
    max_tokens=16000,
    messages=[{
        "role": "user",
        "content": [
            {"type": "image", "source": {"type": "url", "url": "https://example.com/image.png"}},
            {"type": "text", "text": "Describe this image"}
        ]
    }]
)
```